**Questions and answers: tracing odd eval results to their cause**

The answers reflect the Phase 1 audit checklist (`references/audit.md`) that Claude uses in the `eval-audit-and-sweep` skill, from Anthropic's "Picking the Right Model" workshop.

**A clearly weaker system passed an item that a clearly stronger one failed. Is that a real finding?**
Probably not. The checklist calls these inverted items and treats them as a smoke test. They reveal a task or grader bug, such as an ambiguous label, an over-rigid match or a leaked hint, far more often than a genuine capability inversion, and they are a good place to begin looking closely.

**The bad item came from a template. Is deleting it enough?**
For templated, synthetically generated or model-written tasks, flaws in the output usually point to something upstream. An item-level patch or a post-hoc filter tends to leave siblings of the same bug behind, so the checklist has Claude suggest adjusting the generator and regenerating.

**Why does a score of 0 not say what went wrong?**
The task may test several capabilities at once. If passing needs retrieval and reasoning and formatting, a break in any one yields 0 and the score is undiagnostic. The "one capability per task" check accepts this for a headline end-to-end number and flags it when the user wants to know why systems differ.

**Are there enough examples to trust a small gap between two close systems?**
The suggested target for closely matched systems is about 50 or more cases per slice of interest, with confidence intervals given beside the point estimate. With fewer, run multiple trials per example and report the spread. Twenty to fifty realistic, fast-to-run examples usually suffice at the start, when differences are large relative to noise, and the set should grow as the product matures.